**Q: I want Claude Code to audit our entire codebase and double-check what it finds before showing me anything. Is one subagent enough? If not, how do I start the bigger thing?**

That job calls for a dynamic workflow, a script Claude writes that runs many subagents in the background and returns one result. To start one, ask for a workflow in your prompt.

Use a workflow when a job outgrows a handful of subagents, or when you want findings cross-checked before you see them. A codebase-wide audit, a large migration, and a plan drafted from several angles are typical cases.

A single subagent, an isolated worker that returns a summary, suits quick and focused jobs: researching a question, verifying a claim, or reviewing a file.